Self-hosted environments are a Claude Code feature that runs cloud sessions on infrastructure your organization operates rather than on Anthropic's. Since the session executes inside your network, Claude can call your internal services directly. The feature is in public beta on Team and Enterprise plans. To enable it, an Owner opens the **Cloud environments** admin page at claude.ai/admin-settings/cloud-environments and turns on **Allow self-hosted environments**.